**`organization_id`: required for one key type**

`organization_id`, the query parameter naming the organization that a Plugins API or Connectors API read targets, can't be left off by a Compliance Access Key that has no organization of its own. Such a key sends it on every read, as a linked organization's UUID or `org_`-prefixed ID. A key restricted to one organization is a different case, since that organization is all it can read. Both APIs are part of the Admin API; the Connectors API is in beta for Claude Enterprise and unavailable with HIPAA readiness enabled.